Stale text from a URL that was edited a moment ago can come from the cache of the Claude API's web fetch tool. To have the current version retrieved, at the cost of a slower fetch, set `use_cache` to `false` in the tool definition. The `type` must be `web_fetch_20260309` or newer, so `web_fetch_20260209` and `web_fetch_20250910` do not qualify, and neither do Azure-hosted Microsoft Foundry deployments, which offer only the basic version. This definition uses the latest version:

```json
{
  "type": "web_fetch_20260318",
  "name": "web_fetch",
  "use_cache": false
}
```